Before building a new feature on an older Claude model, a developer should confirm that the model is still supported and learn how long it is committed to remain available. Both answers are kept in one place for every Claude model, whether it is a current one such as Claude Sonnet 5.6 or a legacy one such as Claude Sonnet 5.5. That place is the Claude Platform page called Model deprecations: https://platform.claude.com/docs/en/about-claude/model-deprecations.